A telecom engineer has inherited a company phone system from a colleague who left. She wants to see which backup rules for routing exist, add a new one, correct another and remove one that is obsolete, all from a script.

These are directory backup routing rules, and the Zoom Phone API groups them under its Routing Rules tag. The Phone reference in the partner-built Zoom plugin (anthropics/knowledge-work-plugins) shows five operations on two paths:

```
GET    /phone/routing_rules                   listRoutingRule
POST   /phone/routing_rules                   addRoutingRule
GET    /phone/routing_rules/{routingRuleId}   getRoutingRule
PATCH  /phone/routing_rules/{routingRuleId}   updateRoutingRule
DELETE /phone/routing_rules/{routingRuleId}   deleteRoutingRule
```

Listing and adding use the plain path. Reading, updating and deleting act on one rule, so they carry its `routingRuleId`. She lists with `listRoutingRule`, adds with `addRoutingRule`, makes the correction with `updateRoutingRule` and removes the obsolete rule with `deleteRoutingRule`.